**Incident evals**

An incident eval is the regression test that follows a production incident in the continuous evals practice for Claude Code. Like any eval, it consists of a prompt plus the checks that define an acceptable result. Each production incident gets one, the team that owned the incident writes it, and it stays in the suite afterward. This step comes from Claude Academy's AI-native SDLC playbook.